**Slack Enterprise Grid and Claude Tag access settings**

On a Slack Enterprise Grid, Claude Tag applies access settings workspace by workspace. Each workspace follows the access settings of the Claude organization it's paired to, such as whether that organization restricts who can use Claude. Two workspaces in the same Grid can therefore follow different settings if they are paired to different Claude organizations. A channel shared between workspaces paired to different organizations is a separate case from this per-workspace rule.